**Why history comes before CAD in the rfq-to-quote skill**

The `rfq-to-quote` skill in Anthropic's Claude for Manufacturing plugin takes a customer's request for quote (RFQ) through twelve steps. The order of steps 6 and 7 is deliberate. Step 6 gathers what the plant already knows about the work, and step 7, the design step, builds an internal estimating model in Autodesk Fusion. History goes first because the model plays a secondary role when the plant has a routing for the current revision or actuals it can trust. In that case the model is a cross-check and the quote does not rest on it.

At step 6 the skill pulls cost history, comparables, routings and operation actuals through the `data-consolidate` skill and the ERP. A backflush check is part of this step. When actuals agree within 1%, every one of them is labelled `probable_standard`. Marking only the figure that happens to equal the routing is not enough.

What step 6 finds decides whether a model is built at all. A line with a current-revision routing skips the design step unless the estimator asks for a cross-check. The skip covers step 7 only, and the line still stops at step 8, the approval point called Gate 3.

The same preference for recorded evidence appears at step 10, where the `quote-build` skill applies its hours ladder to each operation. The ladder ranks four sources:

1. routing
2. recorded actuals
3. geometry-derived hours
4. first principles

Where two sources exist for an operation, the variance between them is shown. Setup and run are kept apart, and the step also adds capability flags and a load check by work center.